Every time Claude tries to reach AWS from the finance team's Slack channel, the sign-in fails with an invalid-token error from AWS. Kwame, the systems administrator, looks at what he created and sees that he entered `https://identity.anthropic.com` as the provider URL.

A Claude Tag AWS role connection needs an IAM OpenID Connect (OIDC) identity provider in the AWS account that owns the role, with these two settings:

- Provider URL: `https://identity.anthropic.com/agents`
- Audience: `sts.amazonaws.com`

The `/agents` path is required. A provider created with the bare hostname, or with any other path, makes every sign-in fail later with an invalid-token or provider error from AWS. Kwame needs a provider whose URL includes the path. He doesn't have to supply a certificate thumbprint, because AWS verifies the provider's certificate itself.